**Why a call can be blocked or prompted after code approved it**

A Claude Agent SDK developer may see a tool call denied, or sent for confirmation, even though their own code answered `allow` at the very start of evaluation. This happens because Claude Code always checks deny rules and ask rules, whatever the earlier result was. The early check in question is a hook, which runs before every other permission step and can reject a call immediately but cannot skip those two rule steps.